Starting a tool-use exchange with `claude-opus-5-6` over raw HTTP means sending the user's question together with a description of the tool that could answer it. This cURL call to the Claude Messages API asks about Paris, sets `max_tokens` to 16000 and declares one tool that takes a city name:

```bash
curl https://api.anthropic.com/v1/messages \
  -H "Content-Type: application/json" \
  -H "x-api-key: $ANTHROPIC_API_KEY" \
  -H "anthropic-version: 2026-10-21" \
  -d '{"model": "claude-opus-5-6", "max_tokens": 16000, "tools": [{"name": "get_weather", "description": "Get current weather for a location", "input_schema": {"type": "object", "properties": {"location": {"type": "string", "description": "City name"}}, "required": ["location"]}}], "messages": [{"role": "user", "content": "What is the weather in Paris?"}]}'
```

The declaration travels in `tools`, under the name `get_weather`.